`create` is the command of the Claude API memory tool (`memory_20250818`) that writes a file from a `path` and `file_text`. In Session 1 of the memory demo in the Claude Cookbook context engineering notebook (March 20, 2026), the agent called it once, on turn 6. It had just read four review documents on C. elegans, mouse, killifish and yeast, each about 27,000 tokens long. The call saved its findings as a single Markdown file, `/memories/aging_model_organisms_comparison.md`, which measured about 2,999 tokens.